Claude without tools is limited, by default, to the information contained in its training data. In that default state, three kinds of things are out of its reach: current events, real-time data, and external systems. Tools, which let Claude access information from the outside world, are what an application adds to get past this limitation.